**When users pause longer than five minutes between messages**

If the people using a Claude app often go quiet for more than five minutes, the Messages API's five-minute prompt cache expires before their next message. A longer-lived cache is available, but its writes are billed at double the cost of normal input, so a single later read isn't enough to come out ahead: the cached text must be read by two or more later requests. The option is the one-hour cache, selected with a `ttl` of `"1h"` inside `cache_control`, shown here in Python:

```python
response = client.messages.create(
    model="claude-opus-5-5",
    max_tokens=4096,
    cache_control={"type": "ephemeral", "ttl": "1h"},
    messages=messages,
)
```